**No DNS record to add before launch**

Adding a DNS record to prove a domain is not part of every Linked billing launch. Picture an app in this Claude Platform OAuth beta that has no homepage and a redirect URI on `auth.example.com`, a domain its owner has never proven. It can be published, provided client authentication is already set up and the owning organization is one that Anthropic invoices for API usage. Domain proof, the homepage and the redirect URI rule are all waived under that arrangement, called invoiced billing.